Fidelity is the condition that decides how a chart should go into a PowerPoint deck produced as a file. Where it matters, an embedded PNG image rendered from the model is preferred to a native pptx chart. Claude receives this guidance from `pptx-author`, the skill for headless managed-agent deck building in the market-researcher agent plugin of Anthropic's financial-services repository.